**Which labs count as "serum chemistry" in the NIH/FDA protocol template's example visit schedule, and what kind of pregnancy test does it mean?**

Two footnotes to the example Schedule of Activities answer this in the NIH/FDA clinical trial protocol template that accompanies Anthropic's `clinical-trial-protocol` skill. Footnote a lists the serum chemistry panel: albumin, alkaline phosphatase, total bilirubin, bicarbonate, BUN, calcium, chloride, creatinine, glucose, LDH, phosphorus, potassium, total protein, AST, ALT and sodium. Footnote b specifies a serum pregnancy test for women of childbearing potential. Both belong to an example schedule of visits and procedures, which the template says should be modified as appropriate for the trial.